**How does an MCP client know what kind of result it just received?**

*I've been guessing by checking which keys are present, which feels fragile. Is there a proper marker in Model Context Protocol 2026-07-28, and does my server have to send it too?*

Look at `resultType`. This string field belongs to the base `Result` type and indicates the type of the result, which lets the client determine how to parse the object. `InputRequiredResult` inherits it, and the schema's examples of that type use `"resultType": "input_required"`. On the server side it is mandatory: servers implementing protocol version 2026-07-28 MUST include `resultType`. One exception matters for clients. Servers on earlier protocol versions don't include the field, and a client receiving such a result MUST treat the absent value as `"complete"`.